A pull request targets a branch guarded only by a classic branch protection rule, and the repository's default branch has no protection. The review of that pull request gets none of the repository's review-only instructions, not even the root file. Claude Code's Code Review treats this as a case where protection settings can't be confirmed, and in every such case it skips `REVIEW.md` entirely. The recommended setup is to keep the file on the default branch and protect that branch.